**Merge or swap? Look at the earlier block**

A Claude response was left out of `messages`, and an async call now has a new result while the last `user` message already contains one for that call. Only one can stay. If the existing block carried partial output, the two outputs are merged and the newer `status` is used; otherwise that output is lost, and wording such as "so far" does no harm since the Claude API passes on a late result's `status`. That block is a progress update. If a final result meets the call's first running result instead, the final result stands alone and retains the job ID.